**Finding out why an MCP event type was excluded**

An event type with invalid `x-mcp-header` annotations gets excluded, and the MCP Inspector web client tells you which types were affected and why. The same view shows the server's types from its `events/list` response, describing each one and naming the delivery modes it allows. Look under **Event types** on the Events tab, available when a modern-era server declares the Events extension (`io.modelcontextprotocol/events`).